**Q: I'm new to the Anthropic Python SDK. I called `client.messages.parse()` with my Pydantic class as `output_format` and it came back fine. Where on the response is my actual data? Do I have to dig out the text and parse the JSON myself?**

No manual parsing is needed. The parsed result is on `response.parsed_output`. When you use structured outputs, the Claude API feature that makes Claude's response follow a JSON schema you supply, `client.messages.parse()` exposes the structured result through that attribute. The last line here reads it after a call to `claude-opus-5-6`:

```python
from pydantic import BaseModel

client = Anthropic()


class Payload(BaseModel):
    message: str


response = client.messages.parse(
    model="claude-opus-5-6",
    max_tokens=1024,
    output_format=Payload,
    messages=[{"role": "user", "content": "Write a message for an invalid email."}],
)

print(response.parsed_output)
```